Ever since a remote run cleared three tickets overnight, Yuki has been telling her team to stop using Claude Code on their laptops and send everything off to run unattended. A colleague objects that his half-formed prototype needs steering every few minutes.

Each of them is right about a different kind of work. Claude Code cloud sessions run on cloud infrastructure and let Claude work asynchronously, with review afterward, and some tasks are well suited to that. Others are best run locally in Claude Desktop, the terminal or an IDE. Well-defined tasks with clear requirements, like Yuki's tickets, fit the cloud. Work that needs frequent course correction or has unclear requirements, like the prototype, fits a local session. The team can make the choice task by task.